**How should I verify that a new MCP tunnel on Claude Platform works? My usual HTTPS check with curl against the proxy port fails.**

Send a request through a Managed Agent or the Messages API; that's the way to verify the tunnel.

The curl failure is normal. Running `curl https://<proxy>:8080` produces `wrong version number` because the proxy's listener on that port is plaintext WebSocket. TLS is present, but it occurs inside the WebSocket stream; this is the inner TLS from Anthropic to your proxy. The error is therefore expected and isn't a sign of a fault. Real certificate rejections show up in the proxy log as `tls handshake failed`. MCP tunnels on Claude Platform are in research preview.